Devon launches Claude Code with extra instructions passed through `--append-system-prompt`, and he wants proof that his own wording reached the session. He has been scrolling through every request in his traces, finding it on only one, and suspects a bug.

That is the expected behavior of `user_system_prompt`, an attribute on the `claude_code.llm_request` span in Claude Code's OpenTelemetry traces (beta). Claude Code emits it once per session, not per request. It contains only the system prompt text you supply yourself, through the `systemPrompt` SDK option or the `--system-prompt` and `--append-system-prompt` flags.

The attribute requires `OTEL_LOG_USER_PROMPTS` on top of detailed beta tracing, which is `ENABLE_BETA_TRACING_DETAILED=1` plus `BETA_TRACING_ENDPOINT`. Interactive CLI sessions also need an allowlisted organization, while Agent SDK and `-p` sessions don't. It is outside the stable span schema, is truncated at 60 KB by default, and belongs to a mode intended for debugging only.